A prompt that handles 80% of a task correctly on the first pass can leave users with a noisy, annoying agent. Two stopgap fixes fell short in one real case: hand-rewriting the prompt after each observed failure improved usability without scaling, and better context files such as AGENTS.md helped only partly. The case was the internal code review agent at Warp, the AI-powered terminal company, whose engineers had complained of unhelpful comments and low-quality output.